**Code review: an overly broad federation rule for AWS access to the Claude API**

A pull request proposes a Workload Identity Federation (WIF) rule for one Lambda function. A federation rule decides which identity tokens map to an Anthropic service account, and here the tokens come from the AWS STS `GetWebIdentityToken` API. The proposed `match` block reads:

```json
{
  "subject_prefix": "arn:aws:iam::123456789012:role/*",
  "audience": "https://api.anthropic.com"
}
```

**Reviewer's comment.** The audience is fine, provided the function passes `https://api.anthropic.com` when it requests its token. The subject needs narrowing. In an STS token, the `sub` claim holds the calling role's ARN in the form `arn:aws:iam::<account>:role/<role-name>`. A wildcard like this one is justified only when several IAM roles should share one Anthropic service account. We have a single role, `inference-worker`, so the rule should name its exact ARN.

**Requested version of the whole rule:**

```json
{
  "name": "prod-inference",
  "issuer_id": "fdis_...",
  "match": {
    "subject_prefix": "arn:aws:iam::123456789012:role/inference-worker",
    "audience": "https://api.anthropic.com"
  },
  "target": { "type": "service_account", "service_account_id": "svac_..." },
  "workspace_id": "wrkspc_...",
  "oauth_scope": "workspace:developer",
  "token_lifetime_seconds": 600
}
```

**Author's question.** What if we later need finer control than the role ARN and audience give us?

**Reviewer's answer.** Add a `condition` written in Common Expression Language (CEL). The token includes a claim named `https://sts.amazonaws.com/` that contains `aws_account`, `org_id`, `principal_id` and any `request_tags` supplied in the request, and a condition can match on those values.